A translational scientist wants help working out which patients are most likely to suit a therapy, and her department head wants a model the team can steer and trust. AstraZeneca addressed both points in a testimonial on Anthropic's Claude for Life Science Teams page. It called AI "a defining force reshaping how we operate across R&D end-to-end," and said AI-powered R&D yields deeper biological insights that help deliver life-changing medicines, "including novel approaches for patient selection." On trust, AstraZeneca pointed to interpretability. It said "Claude's commitment to mechanistic interpretability provides a safe, secure, and steerable model to empower our science-first approach." These are AstraZeneca's own assessments of how AI and Claude fit its research and development.